**From a platform's link** is the option to select in Anthropic's Verification Portal if the form asks how you're applying and a software vendor sent you the link. The portal calls a vendor a platform or partner. The steps are:

1. Open the link and sign in to your company's organization. With no organization yet, create one and select **Company or organization**.
2. Click **Link profile**, which links the organization to your user profile at the vendor.
3. Open **Enterprise Frontier Safeguards** (in beta) among the offered programs, start the application, and follow the prompts.